**Desktop pictures and direct page reading: what `browser_toolset_20260801` changes**

An agent can handle a web task by working from pictures of a whole desktop. Anthropic's browser use tool, `browser_toolset_20260801`, offers another route on one condition: the agent only needs the web. In that case the agent can read a page directly.

| Question | Working from desktop pictures | Working with `browser_toolset_20260801` |
|---|---|---|
| What area is covered? | A whole desktop | The viewport (page display area) of a browser that the developer's application hosts |
| What does the agent work from? | Pictures | The accessibility tree, elements, forms and tabs, read directly |

The accessibility tree in the second row is the structured description of a page that a browser makes available to assistive technology.

Direct reading does not remove visual control. The toolset keeps screenshot-and-click control as its base and adds five capabilities on top of it:

- element references
- form input
- tab management
- download reporting
- file upload, which is opt-in

Several of these additions line up with what the toolset reads. It reads elements and provides references to them, it reads forms and provides form input, and it reads tabs and provides tab management. The remaining two additions concern files: downloads are reported, and uploads are available when the developer opts in.